**Q: HTML previews in our SSH sessions now run JavaScript. How do I switch that back off?**

In third-party deployments, Claude Desktop v4.23118.0 (2026-11-05) changed HTML previews in SSH and WSL sessions to run the page's inline scripts. To keep them off, set `disableBrowserExternalNavigation` in Claude Code's managed settings. That setting has a second effect: it also limits the Browser pane to localhost. If you are creating a new managed settings file for this, add `parentSettingsBehavior: "merge"` to it so that Claude Desktop's policy is kept.